**`CLAUDE_GATEWAY_LOG_FORMAT`**

`CLAUDE_GATEWAY_LOG_FORMAT` is an environment variable read by the Claude apps gateway, the server that `claude gateway --config gateway.yaml` starts. Setting it to `json` makes the gateway write its operational log lines as JSON objects, each with severity, time, and message. It governs the shape of those lines, while a different variable, `CLAUDE_GATEWAY_LOG_LEVEL`, governs their verbosity.

```
CLAUDE_GATEWAY_LOG_FORMAT=json claude gateway --config gateway.yaml
```